`ant apply` checks where its credentials lead before it touches any Claude API resource. The `claude-lock.json` lockfile records an organization and a workspace, and the `ant` CLI command refuses credentials that resolve to a different one of either. For CI, this means picking an identity with access to exactly the recorded organization and workspace. The job should obtain that identity through Workload Identity Federation, in which the job's identity token is exchanged for access, instead of keeping an API key stored in the pipeline.